**Free to browse the files, supervised when changing them**

A property manager's Java application uses an agent to update rental listings. Letting it read listing files freely is fine, but staff want to approve changes to a file first, and turning editing off entirely would defeat the purpose.

Claude Managed Agents (beta) handles this per tool. Each entry in the `configs` array of `agent_toolset_20260401` can set a `permission_policy`. The policy controls whether that tool's calls run without confirmation, require confirmation, or go to the server, which evaluates each call. The developer can give the `edit` and `write` entries a policy that requires confirmation while `read` runs without it.

Spelling varies by SDK language. Java and PHP use `permissionPolicy`, so that is the name in this application, while C# and Go use `PermissionPolicy`.